Fatima supports a sales team's call-notes bot, and sign-in has started failing. One test machine returns the number 11 and another returns 8.

Both are authentication results from the Zoom Windows Meeting SDK, described in the Zoom plugin's troubleshooting guide in `anthropics/knowledge-work-plugins`. Code 11 is `AUTHRET_JWTTOKENWRONG`: the JWT token, the credential the app authenticates with, is wrong. Fatima should regenerate it with the correct app credentials.

Code 8 is `AUTHRET_OVERTIME`, a timeout, and the guide gives two different readings of it. Its error table says to check the network and retry. Its quick reference attributes the code to an expired JWT token and says to generate a fresh one. For the machine showing 8, Fatima has two things to try: a network check with a retry, and a newly generated token.